# Starting an MCP App Widget with `@modelcontextprotocol/ext-apps`

An MCP app adds interactive widgets, such as forms, pickers and confirm dialogs, that render inline in chat. Three parties take part: the widget, which runs in an iframe; the host, which mounts that iframe; and the MCP server, which supplies the tools. Anthropic's `mcp-server-dev` plugin, in the GitHub repository anthropics/claude-plugins-official, describes how they communicate in `apps-sdk-messages.md`, a reference file of its `build-mcp-app` skill.

One package, `@modelcontextprotocol/ext-apps`, serves both ends. Browser code gets the `App` class, and server code gets the helpers `registerAppTool` and `registerAppResource`. Messages travel in both directions over a persistent channel.

The `App` constructor takes three arguments in order: an object with the widget's name and version, a capabilities object, and an options object. Below, "MyWidget" stands in for a real name.

```js
const app = new App(
  { name: "MyWidget", version: "1.0.0" },
  {},                       // capabilities
  { autoResize: true },     // options
);

app.ontoolresult = ({ content }) => {
  const data = JSON.parse(content[0].text);
  renderUI(data);
};

await app.connect();
```

With `autoResize: true`, a `ResizeObserver` is wired up that emits `ui/notifications/size-changed`, and the host iframe's height then tracks whatever the widget renders. Leave the option out and the frame keeps a fixed height, clipping tall content. The reference advises setting it on any widget whose height depends on data.

The order of the remaining lines matters. `ontoolresult` is the main way data enters a widget: it fires when the tool handler's return value is piped in. That result may arrive immediately after the connection is made, so the handler has to be assigned before `await app.connect()`.